Creating a matter does not make it the active one in Anthropic's privacy-legal plugin from the claude-for-legal repository. Claude is instructed to leave the active matter alone and ask whether the user wants to run `/privacy-legal:matter-workspace switch <slug>`. By that point the new folder holds a templated `matter.md`, a `history.md` containing one "Opened" entry and a blank `notes.md`. These are the closing steps, after intake, of the `new <slug>` subcommand in the matter-workspace skill.